**`end_before_start` and `duration_mismatch`**

`end_before_start` and `duration_mismatch` are the two integrity flags that Claude for Manufacturing's data-consolidate skill applies to `downtime_events`. The first marks a row whose `ended_at` is earlier than its `started_at`. Its stated duration is not trusted, so its minutes are held out of every minutes total and the minutes ranking, the stoppage still counts as an event, and the exclusion is stated with the row. The second marks a row whose stated duration differs from end minus start by more than a minute. Both figures are shown, and the minutes are held out until the plant says which is right.